**We're putting a Zoom integration on a lobby kiosk that has no browser and barely any keyboard. How is a user supposed to sign in on that thing?**

They don't sign in on the kiosk itself. Use Zoom's Device Authorization Flow, which the partner-built Zoom plugin's OAuth guide recommends for devices without a browser, such as smart TVs, kiosks and IoT devices, and for devices with limited input capabilities. The user gives authorization on a separate device, for example a phone or a computer. The grant type for this flow is:

```
urn:ietf:params:oauth:grant-type:device_code
```

The guide classes it as a three-legged flow, meaning a user authorizes the app, just as in User Authorization OAuth.